**Beginner here. In the orchestration example, why is there a `calls` variable when `stop_reason` already exists?**

The stop reason alone doesn't show whether a response contains tool calls: a `max_tokens` response may or may not have any. After appending the assistant content to `messages`, the main loop of Anthropic's Python orchestration mode example for the Claude API checks both:

```python
if response.stop_reason == "pause_turn":
    continue
calls = any(block.type == "tool_use" for block in response.content)
if response.stop_reason not in ("tool_use", "max_tokens") or not calls:
    text = "".join(
        block.text for block in response.content if block.type == "text"
    )
    return text
```

Tool handling runs only when the stop reason is `tool_use` or `max_tokens` and at least one `tool_use` block exists. Otherwise the joined text is the answer. `pause_turn` is tested earlier and simply repeats the request, and `MAX_MAIN_TURNS` limits the iterations.